The type checker rejects a Ruby payroll FAQ bot after its Claude SDK upgrade. Sorbet turns down message objects that it used to accept, and one alias that the signatures relied on can't be found.

In Ruby SDK v2 (Claude API version `2026-10-21`), `Anthropic::MessageParam` is a union of `Anthropic::UserMessageParam`, `Anthropic::AssistantMessageParam`, and `Anthropic::SystemMessageParam`. For Sorbet this has two effects. Used as a type, `Anthropic::MessageParam` stops accepting an instance, and `MessageParam::OrHash` has been removed.

Where a signature should cover any of the three role classes, name `Anthropic::MessageParam::Variants`. For beta messages the matching name is `BetaMessageParam::Variants`, under `Anthropic::Beta`. `OrHash` now lives one level down: every role class has its own, such as `Anthropic::UserMessageParam::OrHash`, so signatures that used the removed alias can refer to those.